**Clearing leftover tool calls after an interrupt**

A warehouse app lets staff halt an inventory audit midway. Its developer assumed that halting wiped out pending stock lookups, so the client ignores them, and the calls stay waiting.

In Claude Managed Agents (beta), the audit is a workflow run, a background program whose agents work in their own session threads. After `user.interrupt`, a thread's tool call might still wait on the client, and each one needs an answer. A call that asks for confirmation is cancelled by denying it. An allowed custom tool call is cancelled with a result that has `is_error` set to `true` and `content` text giving the reason. These are the two event shapes in Python, where `event` is the waiting call:

```python
deny = {
    "type": "user.tool_confirmation",
    "tool_use_id": event.id,
    "result": "deny",
}
cancel = {
    "type": "user.custom_tool_result",
    "custom_tool_use_id": event.id,
    "is_error": True,
    "content": [{"type": "text", "text": "Staff halted the audit."}],
}
```

The client sends whichever fits through `client.beta.sessions.events.send`.